**Doesn't keeping old messages for an async call defeat compaction?**

*If I have to resend the entire pre-summary history because an async tool is still running, I'm spending all those input tokens again, aren't I?*

Not when the `compaction` block contains a summary. With threshold compaction (beta) on the Claude Messages API, just two items from the retained messages are then counted as input tokens: the running call and its latest result. Claude continues to receive both of them. The remaining retained messages don't add to the input count. Retaining the history also lets the call take its later `tool_result` blocks normally, and that part holds whether the block has a summary or not. The reduced token count is the piece that depends on a summary being present.